**Q: I'm new to running learning programs at a biotech, and my first instinct is to package AI training as another mandatory compliance module. How does Anthropic suggest framing it?**

Anthropic's Enterprise AI Transformation Guide for Life Sciences recommends against that framing. In Step 3, "Scale impact," the guide says to treat training "not as compliance modules but as an investment in your people's ability to deliver better science with less administrative drag." The goal it sets has two parts: staff produce better science, and they lose less effort to administrative work along the way. That view matches the guide's description of what organization-wide adoption needs, which includes structured training that builds real capability.